Priya maintains a payments service and wants her CI pipeline to post a one-line summary of how many bugs Claude found on each pull request. Her first attempt counted inline comments, which was fragile.

Code Review, the managed service in which Claude reviews GitHub pull requests, publishes these numbers in a machine-readable form. Its check run, named `Claude Code Review`, has Details text stored in the `output.text` field. The first line of that text, called the severity line, is an HTML comment that holds the count for each severity level as JSON:

```text
<!-- code-review-severity: {"nit":1,"normal":2,"pre_existing":0} -->
```

Priya's script can use these counts to post its summary or to gate a merge. If she writes her own parser, it should take the counts from the first line only, because later lines can include file names from the pull request.